**I've run e-signature processes for years and I'm now looking at the Zoho Sign connector in the Claude marketplace. My understanding is that it can automate signing flows and keep an eye on where documents stand, but only if it's been granted the right access. Do I have that correct?**

You do. Zoho Sign's Claude marketplace listing says the MCP connector can automate signing workflows and monitor document status, and it attaches a condition: "With the required permissions." Both abilities, the automation and the status monitoring, depend on the connector having those permissions. Plan for that when you set it up, since the listing makes the claim only for a connector that holds the access it needs.